**Choosing a Claude model: measure, then price**

Claude model selection is a measurement problem. Anthropic's Claude models really do differ in capability, speed, and cost, but a published comparison has never seen your particular prompt, so it cannot say how a given model will perform on your task. The reliable approach has two stages in a fixed order. First, measure how often each candidate Claude model gets your task right. Only after that measurement is done do you look at what each model costs.